**What Terraform state and saved plans expose when using Anthropic's provider**

A user's configuration appears in plain text in Terraform state and in saved plans, according to Anthropic's caution for people running its example configurations. For advice on protecting them, readers are pointed to "Keep state and plans safe". The caution and the pointer are found in `examples/README.md` in the Anthropic Terraform provider's repository, anthropics/terraform-provider-anthropic.